**Getting review findings posted on the pull request**

For findings to show up on the pull request itself, with one inline comment per issue or one summary comment if there are no issues, the Claude Code GitHub Action workflow has to ask for that in its prompt. When the prompt invokes the `code-review` plugin's skill, the flag that does so is `--comment`. Leave it in, along with the `claude_args` line that allows the inline comment tool.

```yaml
prompt: "/code-review:code-review --comment ${{ github.repository }}/pull/${{ github.event.pull_request.number }}"
claude_args: '--allowedTools "mcp__github_inline_comment__create_inline_comment"'
```